**So if I connect Areta to Claude, it's basically just a lookup for old conversations, right? Nothing beyond finding a quote?**

Recall is only one of three uses that Areta's Claude marketplace listing describes. Areta is a plugin that makes memories out of conversations captured with your wearable, and the listing says that connecting it lets you recall what was said, connect ideas across conversations, and turn past discussions into useful drafts and next steps. Finding something a person said is the first of these. The second draws links between separate conversations, and the third produces new material, drafts and next steps, from discussions you have already had.